Five weeks in, a team lead finds the excitement over their AI tool has faded and the outputs feel bland. Daniel Jacobson, Director of Product Management for Developer Products at HubSpot, warned about this pattern in Anthropic's Q&A on Claude Cowork: "Week one feels magical, week five feels disappointing if you didn't invest in scaffolding." The pitfall, Jacobson said, is letting Cowork stay generic. Jacobson's third piece of advice was to treat personal and team knowledge bases as architecture and to spend time on that information scaffolding, because in Jacobson's view scaffolding improvements often compound as much as, or more than, model improvements. The combination Jacobson named is skills (reusable guidance for repeated tasks), connectors (integrations with other tools) and structured memory, which together turn Cowork from a chatbot into a thinking partner.